"We never touch the settings, so which one do we pick?" asks the lead of a two-person team maintaining a ferry-timetable app. Their choice is between Claude Sonnet 5.5 and Claude Opus 5.5 for automated bug fixes. The defaults differ: Claude Opus 5.5 defaults to `medium` effort and Claude Sonnet 5.5 to `high`, where effort is the setting that trades cost for intelligence. With both at those defaults on Anthropic's 478-problem SWE-bench Pro coding subset, Claude Opus 5.5 solved about 5 percentage points more tasks for about twice the cost. It also did slightly more work per task than Claude Sonnet 5.5. These scores are not comparable to the public leaderboard. The team should run both models on a sample of real tickets and decide whether the extra fixes justify roughly double the spend.